A marketing writer at a bookshop chain has two ideas for how to instruct Claude to write product blurbs and cannot tell which works better. The Anthropic Console gives her two tools, both described in Anthropic's July 9, 2024 announcement. She can create a new version of her prompt and re-run the test suite, the set of test cases she already has, which Anthropic said makes refining a prompt take fewer steps and lets users iterate quickly. She can also compare the outputs of two or more prompts side by side. Putting her two versions next to each other shows the blurbs each one produced, so she can pick one or write a third version and run it again.